**Checking a profile's Google keys and buckets from the command line**

To see which encryption keys and Cloud Storage buckets a user profile has for Claude on Google Cloud's Agent Platform, send a GET request to the Claude API from a shell:

```bash
curl https://api.anthropic.com/v1/user_profiles/$USER_PROFILE_ID/providers/google/data_controls \
    -H 'anthropic-version: 2026-10-21' \
    -H 'anthropic-beta: user-profiles-2026-09-04,google-managed-data-controls-2026-09-01' \
    -H "Authorization: Bearer $ANTHROPIC_API_KEY"
```

The `anthropic-beta` header here carries two comma-separated values, and the API key goes in a bearer `Authorization` header. The value `google-managed-data-controls-2026-09-01` is required because this endpoint, Get Google-Managed Data Controls, is a beta.